A developer builds an internal app that drives Claude Code through the SDK. He asks what becomes of commands running in the background when his app, the host of the session, goes away.

Claude Code 2.1.333 changed the answer. SDK sessions now end background commands, monitors and wakeups once two conditions hold: the host is gone, and no subagent is running. To opt out of this behavior, he sets an environment variable:

```bash
CLAUDE_CODE_PRINT_BG_WAIT_CEILING_MS=0
```

The same change touched the output format: stream-json now adds `keep_alive` lines. If his app reads stream-json line by line, he should expect those lines among the others after moving to 2.1.333.